"Manages images: reads, writes and deletes them." That caption, drafted by a technical writer at an interior-design app for one of Anthropic's roles in a customer's Amazon S3 bucket, overstates what the role can do.

The role in question is media-erasure, from the Enterprise Frontier Safeguards (EFS) Terraform setup file for a customer-held bucket on Claude Platform. Its policy, `anthropic-media-erasure`, holds exactly two statements. `ListMediaVersions` allows `s3:ListBucketVersions`, and `HardDeleteMediaVersions` allows `s3:DeleteObjectVersion`. Both stop at `media/*` and `safeguards-data/media/*`.

Nothing in the policy grants `s3:GetObject`, `s3:PutObject`, `s3:DeleteObject` or any KMS action. An accurate caption reads: "Lists versions under the two media prefixes and permanently deletes them." The writer can check the wording against the published copy of the file, which is for review only. The customer runs only the file from the **Connect storage** dialog box.